Git submodules get limited treatment in Claude Code's `/diff` command, which shows working-tree changes. Among the changes that `/diff` reads from git, a submodule is listed as a single entry, and it is listed only when the commit it points to changes. Edits to files inside the submodule don't appear in those git-derived changes, so don't rely on that list to review work done within a submodule.